Three separate problems hit a machine shop on one morning, and the obvious fix for each sends work to the same cell. The master scheduler wonders whether the report will merge the fixes into one plan.

The `daily-production-report` skill in Anthropic's Claude for Manufacturing plugin proposes schedule moves per significant exception, not for the day as a whole. Where several exceptions each need a move and the moves interact, it tells Claude to say that they interact and stop rather than compose them into a schedule.

The wording in its file `reschedule-scope.md` is: "These three exceptions all want cell B. Individually each move works; together they conflict, and untangling that is a scheduling decision rather than something I can check. Here are the three moves separately, with the conflict named."